A security analyst at a parts manufacturer has built filters for messages coming into an engineering agent. Asked to cover its replies as well, she wonders whether to start from scratch and what the new filters should look for.

According to Anthropic's guide "Zero Trust for AI agents", the techniques from input sanitization apply to output filtering as well, but the objectives differ. Input sanitization protects agents from malicious actors. Output filtering is typically used to prevent data loss.

The guide points to an advantage at the output stage: an organization knows the data it owns and processes, which puts it in the best position to develop patterns that match that data. She can reuse methods such as pattern matching, aiming them now at her company's own credentials and sensitive business data rather than at known injection techniques.